Whether an application reached Claude through the Claude API, through Amazon Bedrock, or through Vertex AI, it could drop the beta header from requests that gave Claude tools as of May 30, 2024. All three platforms were covered by the same release note. The feature that left beta on that date, and stopped requiring the header as a result, was tool use.